A site reliability engineer is adding colored badges to a monitoring page for Claude Managed Agents on Amazon Bedrock. He coded only two states, busy and not busy, and some execution threads inside sessions now show a blank badge.

The field behind those badges is `status` on the session thread object in the beta Managed Agents API on Amazon Bedrock. It gives the thread's current execution status and has four possible values:

- `"running"`
- `"idle"`
- `"rescheduling"`
- `"terminated"`

His two badges covered `"running"` and `"idle"`, so he adds cases for `"rescheduling"` and `"terminated"`. He had also planned an "archived" badge, but no such status value exists; the archive time is in the separate `archived_at` field. The thread object that Archive Session Thread returns carries both fields.